**Am I right that the claude-for-legal material-contract-schedule skill is there to back up a rep in the purchase agreement?**

Yes. The stated purpose of the material-contract-schedule skill, part of Anthropic's corporate-legal plugin, starts from a representation (a "rep") in the purchase agreement: "Schedule 3.X lists all Material Contracts." The skill builds that schedule from the diligence findings. It shows which contracts are material under the agreement's own definition, and it presents them in the format the agreement requires. The skill does not draft the rep itself. Its job is to populate the schedule that the rep refers to.